While tidying payment records for his event-catering company, Andre spots two entries with nearly matching names and is tempted to have them combined into one line.

The tax-season-organizer skill, from Anthropic's small-business plugin, tells Claude not to auto-merge payees because their names sound similar. Its bad example merges "Bob Smith" with "Robert Smith Design LLC". The two could be different people, or they could be one person's sole proprietorship and that same person's LLC.

The skill has Claude flag likely duplicates for human review, showing each amount and the combined total:

> "These look like they may be the same person — confirm before filing: Bob Smith (USD 1,200) | Robert Smith Design (USD 800) — combined would be USD 2,000"

Andre sees both records and confirms whether they match before anything is filed.